**I've been asked to draft a charter for an MCP group and would rather not start from a blank page. Is there something I can copy, and where would I find it?**

There is a copyable template. In the reference implementation of SEP-2149, the Model Context Protocol (MCP) group governance proposal created 2025-01-15, the charter template (Part 2 of the SEP) lives here:

```
docs/community/charter-template.mdx
```

It is linked from the Working and Interest Groups page on modelcontextprotocol.io, which holds the governance rules (Part 1). Both pages were added to `docs/docs.json` under the Community → Governance navigation group. The template gives a Working Group or Interest Group the structure for documenting its mission, scope, leadership and work. Since SEP-2149 has Final status, these locations describe the design as accepted.